**Design note: approvals for an unattended operations agent on Claude Fable 5.2**

*Context.* Our agent runs on Claude Fable 5.2, applies database migrations and messages other teams. Its system prompt includes Anthropic's suggested "Finishing work" section, which tells the model to persist instead of stopping while work is owed.

*Decision 1: the application holds the gate for irreversible steps.* With the persistence text in place, Claude Fable 5.2 checks in less often. The text itself says that it doesn't override confirmation for risky or destructive actions, but we still keep a confirmation step of our own for anything risky or irreversible.

*Decision 2: deliberate blockers stay untouched.* The prompt separates routine trouble, such as a timeout, from barriers someone set on purpose: a file marked not to be touched, access withheld intentionally, a safety guardrail. For the latter, the agent leaves the barrier alone, states plainly what it found and looks for another safe way to finish. Stopping outright is treated as very rarely merited, for instance when the task can't advance without user input or a deliberate blocker shouldn't be worked past.

*Decision 3: approval rules name specific actions.* A draft rule required approval for "sending messages to people outside this conversation". We dropped it. When Anthropic tested a rule with that item on simulated tasks where nobody was available to approve, Claude Fable 5.2 held back roughly half of its routine requests to colleagues and other teams.

*Decision 4: approvers spell out what they approve.* A lone "continue", "go" or thumbs-up isn't our format. Operators reply with the action and its target, as in "Yes, run the migration on the staging database."